An engineering lead, Owen, has to defend a Zoom design choice at a review meeting. He knows a colleague will ask why the team passed over the other options, so a bare product name won't be enough.

The plan-zoom-product skill in the Zoom plugin for Claude is written to supply that reasoning. Once Claude has classified the problem, the skill's workflow closes with three steps. Claude recommends the primary Zoom surface (the Zoom product or interface to build on, such as Webhooks or WebSockets) and lists the minimum supporting pieces. It then explains why the rejected alternatives are worse for this case. Finally, it ends with a concrete next-step plan.

Owen can take the explanation of rejected alternatives into his review, since it is tied to his own use case, and hand the next-step plan to the team.